**Our AWS organization denies access from external accounts by policy. Will that get in the way of an S3 bucket for Enterprise Frontier Safeguards?**

It needs attention early. With Enterprise Frontier Safeguards (EFS), in beta on Claude Platform, Anthropic reads and writes the Amazon S3 bucket you provide, and Anthropic's AWS account sits outside your AWS organization. If your organization blocks outside accounts with resource control policies (RCPs), ask for an exception for Anthropic's AWS account.

Make that request during planning, while you're choosing the bucket's cloud account and region, rather than leaving it until your cloud admin runs the setup file from the Claude Console. That file creates the bucket and a key and gives Anthropic access.